**I'm new to the Concentriq LS plugin for Claude and I thought it stopped at images and annotations. Is there nothing for analysis results or other helper functions?**

There is. The Concentriq LS plugin, which connects Claude to pathology images in Concentriq LS, provides two analysis tools, `get_ias_analysis` and `list_ias_analyses`, and its Claude marketplace listing names reading AI analysis results as one of the things Claude can do once connected. Beyond those, the plugin offers `get_search_status`, `get_user_guide_url` and `get_user_notification_settings`. As their names indicate, these retrieve the status of a search, the URL of the user guide, and the user's notification settings. All five tools appear in the same list as the plugin's image and annotation tools, such as `list_images` and `create_annotations`.